Stepwise saturation describes what happens to savings as Claude's effort setting is lowered during an eval-driven cost-reduction search. Every step down saves less than the previous step, while the variance of the results grows. The stopping rule for effort cuts follows: stop inside the noise band, the range of variation the eval shows between runs. Prompt cache health should be rechecked after each effort decision, because on the Messages API the top-level effort shapes the rendered prompt.